A company's founder insists that the pitch describe the business as the leader of an enormous market, and the banker drafting the slide is unsure whether the claim holds up. Simple division can settle it. The ib-check-deck skill, part of the Pitch Agent plugin in Anthropic's anthropics/financial-services repository, includes a plausibility check within its data-narrative alignment step, the step that compares a deck's claims with its data. The skill illustrates the check with a hypothetical case: a company that claims to be "#1 in a $100B market" while reporting $200M of revenue holds a 0.2% share, and that is not #1. Revenue set against the stated market size shows whether such a claim is plausible.